Why does a single round send out so many questions at once, a mathematical economist asks, and are they just five phrasings of the same idea? The plan brief of `/math-proof:siege`, a skill in the math-proof plugin, answers both parts. Each round a judge sub-agent writes queries, self-contained questions that independent workers answer in parallel, up to a cap for that round. While the ledger's [GOAL] line, the headline claim, is still OPEN, the brief tells the judge to prefer using most of that budget, on the grounds that "parallel queries are cheap and independent". It also requires the queries to be "genuinely different attempts at the target, not rewordings of one attempt". So while her existence claim is unsettled, the judge is instructed to send a wide round in which each query tries a different attack.